Noor is adding long-term recall to a chess-coaching agent so that it remembers a student's weak openings. She notices that the feature needs an extra, date-stamped value on its requests and asks why it isn't simply part of the normal API.

That value is a beta header. On Claude Platform, beta headers open up experimental features and new model capabilities before they join the standard API. Memory stores, which let Claude Managed Agents keep information across sessions, are in beta on every model. In the Python SDK they sit under `client.beta`:

```python
for memory_store in client.beta.memory_stores.list(include_archived=True):
    print(memory_store.id, memory_store.name, memory_store.archived_at)
```

The required header is `agent-memory-2026-07-22` on the Claude API, Claude Platform on AWS, and Claude Models on Google Cloud (Anthropic managed). Amazon Bedrock is the exception and uses `managed-agents-2026-04-01`.